**The `X-Api-Key: <key>` line in custom headers**

`X-Api-Key: <key>` is the line to add to `ANTHROPIC_CUSTOM_HEADERS` (the environment variable for extra HTTP headers, supported by the latest `ant`) when a proxy or gateway requires the Claude API key in that header. The `ant` CLI otherwise sends the key in `Authorization`. After adding the line, unset `ANTHROPIC_API_KEY` and `ANTHROPIC_AUTH_TOKEN` so that the CLI doesn't also send `Authorization`. With `--profile`, the line is ignored unless a key or token is piped to the command.